**Emptied `mail.recipients` and now the server is down**

*Wanted to silence all risk detection mail on our self-hosted Claude Managed Agents server, so I deleted every address from the list.*

An empty recipients list prevents the server from starting. To stop all email, remove the entire `mail` section from the settings file and apply the change.

Editing `mail.recipients` is the way to take off individual people: an administrator removes the address and applies the change, leaving at least one recipient in the list.

Before you remove the section, know what you lose. Risk detection sends email in two situations: when a daily check finds new high-risk sessions, and when it pauses an agent. Without the `mail` section, nobody is emailed about either.